**Connectors in a Claude for Teachers school or district organization**

Connectors are off by default in a Claude for Teachers organization that a US K-12 school or district sets up. Admins decide in Organization settings which connectors teachers can reach. The offering includes the Learning Commons connector, which provides state standards, underlying learning components and progressions, and high-quality curricula. Roles, which admins also assign in Organization settings, control which connectors each individual teacher can use.